A core facility manager has several GPUs free for a full day and asks a design team whether they can use them. The team runs Binder Gauntlet, the binder-design skill in anthropics/life-sciences, and its guide says they can. The steps are independent, so several GPUs can run generators and predictors side by side, either on one machine or as cluster jobs. Only the budget sentence in the design brief needs to change.

The guide is careful about what the extra time buys. A day of session time with interface redesign evens out the scores, it says, but only experiments can show whether this produces better binders. The scores measure a predictor's confidence in a modelled interface. For that reason the guide holds that the checks matter even more as the search gets stronger.